**Regular Tool Calling and Programmatic Tool Calling in the Claude API**

In regular tool calling, Claude asks for a tool, the tool runs, and the result comes back into the model's context as input tokens. Claude is the caller in this arrangement. The Claude Cookbook tutorial on Programmatic Tool Calling (PTC), published November 24, 2025 and written for the Anthropic Python SDK, makes this visible. During its regular tool calling run with `claude-sonnet-4-6`, the response visualizer printed `Caller: model (direct)` on every tool call, which means that the model invoked the tool itself.

Two costs follow from this design, and the tutorial's mock team expense API exposes both.

The first cost is time. Each stage of the job passed through the model. Fetching expenses took one Claude API response, checking custom budgets took another, and the final analysis took a third.

The second cost is context. The mock `get_expenses` function can return several hundred records per employee, each with metadata such as receipt URLs, approval chains and merchant details. The response in which Claude requested eight `get_expenses` calls consumed 2,473 input tokens. The next response, with those expense records in context, consumed 51,744.

PTC changes where the calls come from. Claude writes code that calls the tools programmatically inside the Code Execution environment, so a round-trip through the model is not needed for each tool invocation. For work with multiple tool calls, this substantially reduces end-to-end latency. The same code can discard irrelevant material before it reaches the context window, for example by grepping for key information in large, noisy files, and this can dramatically reduce token consumption.